A founder of a security startup is comparing AI models and wants to know what tipped the decision for a company in his field. Anthropic's case study on Stairwell, a small cybersecurity firm, gives two reasons that Stairwell selected Claude. The first was capacity: the ability to process massive amounts of security data, which the case study ties to a large context window, the amount of text a model can take in at once. The second was comprehension: a natural ability to understand complex technical information without extensive guidance. These are Stairwell's reasons as the case study reports them, drawn from the company's experience with its own security data.